**`distill_documents_into_knowledge_wiki.ipynb`**

`distill_documents_into_knowledge_wiki.ipynb` is the notebook of the knowledge-wiki quickstart in anthropics/claude-quickstarts, and it opens in JupyterLab:

```bash
jupyter lab distill_documents_into_knowledge_wiki.ipynb
```

The quickstart's setup file, skill.md, has Claude recommend that the user read the "How it works" part of `README.md` before running cells. The pipeline has a few non-obvious steps: the schema seeded into the memory store, one message stating the goal and naming the agents, the checks on what ran, and the read-only analyst attach.